`DlpWebhookBlockedError` and `DlpWebhookRelayError` are two Claude Enterprise Inference hooks errors that don't count toward the circuit breaker, which stops enforcement after sustained failures. `DlpWebhookBlockedError` means no request was sent, because the endpoint URL can't be parsed or isn't an `https://` URL on port 443. `DlpWebhookRelayError`, in the `relay_error` category, means the failure was inside Anthropic's systems and your AI security server usually wasn't contacted. In shadow mode, where a deny blocks nothing, errors of every type are left out of the breaker's count.